Wen runs internal tooling and wants colleagues to reach the company's Claude Gateway at a memorable in-house address, served with a certificate that her team already manages. The gateway is on Cloud Run, deployed with the Terraform module in the anthropics/claude-code repository, where the default setup keeps the `run.app` URL and a Google-managed certificate.

A custom internal hostname or one's own TLS certificate calls for a different ingress value in `terraform.tfvars`:

```hcl
ingress = "INGRESS_TRAFFIC_INTERNAL_LOAD_BALANCER"
```

Wen then places her own internal Application Load Balancer in front of the service. The Claude Gateway Terraform module does not provision that load balancer, so building it is her team's job. Afterwards she sets `public_url` in `gateway.yaml` to the load balancer's hostname and re-applies.